A campground booking site's Claude-powered assistant has a dozen unrelated blind spots, including firewood rules, quiet hours and trailer lengths. Each costs one or two eval cases and none appears in its reference file. The developer wants them all handled this week and asks how.

Claude Platform's eval hill-climbing workflow calls the technique a breadth pass, and it has two moves. First, draft minimal coverage for every uncovered dimension in parallel, just enough to fill each gap. Second, apply all of the drafts at once and run the eval on the combined change.

The loop ordinarily allows one change per round, so that each effect can be traced to its cause. A breadth pass breaks that rule deliberately and is a one-shot move, used because the dimensions are independent and the goal is coverage.